Rent, insurance and the phone bill arrive period after period, and that regularity makes their account codes easy to assign automatically. It gives no permission to pay them. A repeating pattern shows which account a bill belongs in and says nothing about the owner's consent to spend. Claude is given this distinction in the recurring-bills part of the coding rules for the ap-processor skill in Anthropic's small-business plugin.